A Python sync job for a pet-grooming booking platform builds credential settings from a database row. Empty columns become `None`, which serializes to `null`, and the calls fail with a 400 saying "omit the field instead".

The job is managing `environment_variable` credentials in Claude Managed Agents vaults (beta), whose `injection_location` object has `header` and `body` booleans marking where the secret gets substituted. An explicit `null` is refused, whether it stands for the whole object or for either field. The job should leave unset keys out of the payload.

A second 400 is possible afterwards. Every such credential needs at least one enabled location, so a create or update that would leave both `header` and `body` disabled is rejected. Omitted fields inside the object default to `false` on create and stay unchanged on update. To learn the final state, read the response, which always includes both fields with their resolved values.